IT staff and admins on eligible Team and Enterprise plans are the intended readers of a Claude changelog entry in which Anthropic announced a general availability release. The feature released lets members with a matching account connect to supported apps on first use, once an admin has enabled it. Its name is Claude auto-connect, and the two account types listed for it are Team and Enterprise.